How much of the work do you want to write yourself? That question sorts the sandbox-per-session setups for self-hosted Claude Managed Agents, a beta feature. To write both the claiming of work and the sandbox launch in your own code, use the SDK poller. To write only the launch step, on whichever platform you like, while the `ant` CLI claims work and calls you, use a spawn script. To let Anthropic's dispatcher claim work and start a pod for each session on your Kubernetes cluster, install the Helm chart.